Made-up incident threads serve as test fixtures, meaning sample data rather than records of real outages, in Anthropic's On-Call Kit, a reference implementation that puts Claude in a team's incident channel. The anthropics/oncall-kit repository on GitHub keeps them under `test-fixtures/corpus/threads/`. One of them describes skipped integration tests on 2026-05-18 and features two invented people, Jordan Lee and Priya Shah. None of it happened: that thread, named `INC-2004.md`, carries the label "FICTIONAL — test fixture" in its title.